**Q: Two messages are still waiting in my Claude Managed Agents (beta) session's queue when the user hits "cancel." Does the cancellation sit behind them?**

No. Send a `user.interrupt` event: it jumps ahead of any pending user messages and forces the session into `idle`. It is the event meant for "stop", "nevermind" and "cancel" commands. With the TypeScript SDK:

```ts
await client.beta.sessions.events.send(sessionId, {
  events: [{ type: 'user.interrupt' }],
});
```

One state behaves differently. A session created with a budget pauses with `stop_reason: budget_reached` once its cost reaches the cap. While it is paused there, the interrupt is accepted but ignored: it is never persisted and changes nothing. In a multiagent session, an interrupt without `session_thread_id` reaches every non-archived thread, including the primary, so pass that field to stop a single thread.